**For an app review I need the exact list of Google scopes the Claude Console requests under Claude Models on Google Cloud (Anthropic managed). How many are there?**

Three, and the Claude Console of Claude Models on Google Cloud (Anthropic managed) requests nothing beyond them:

```text
openid
email
https://www.googleapis.com/auth/claude.api
```

You may see `email` written in its long form, `https://www.googleapis.com/auth/userinfo.email`. That is the same scope, not a fourth one. The list matters when an administrator allows the app in the Google Admin console and chooses **Specific Google data** under **Access to Google data**. With that option the app can request only the scopes that were specified, so all three have to be included.